A scope chosen for a workload authorization grant (beta; the means by which a self-hosted Claude Managed Agents server gets an OAuth access token per agent) isn't the limit on access. By default, every caller with a role on the server may create agents and vaults, which means every such caller can pick the scope. The limits are set by the authorization server. If one of its rules covers more than a single agent, other agents are admitted. Anyone able to start or message an agent's sessions also uses that agent's access.